**With our own storage bucket connected to Enterprise Frontier Safeguards, Anthropic's staff still handle the Safety Cases, right?**

No, that review falls to your organization. Customer-owned storage in Enterprise Frontier Safeguards (EFS, in beta) needs Anthropic Human Review to be off. With it off, people at your own organization must review the Safety Cases.

On Claude Platform, accepting the EFS terms is what enables an Organization Admin to turn off Anthropic Human Review. When you plan the rollout, choose your reviewers along with the cloud admin and Organization Admin who handle setup, because reviewing Safety Cases continues after setup is finished.